Claude Design turns ideas into working interfaces. The input is a plain-language description, a sketch or a screenshot, and the output is an interactive UI prototype that Claude builds as an artifact. That prototype can be edited directly, shared with a team, or handed to Claude Code, Anthropic's agentic coding tool, to build. Claude Design works inside any conversation with Claude and in the Artifacts tab, and it also has a dedicated space at claude.ai/design.